**CMA Memory and the `agent-memory-2026-07-22` header**

CMA Memory, where CMA stands for Claude Managed Agents, entered the Anthropic TypeScript SDK as a public beta in version 0.91.0, released on 2026-04-23. The beta header `agent-memory-2026-07-22` was added later, in version 0.110.0. That release was dated 2026-07-02, which is earlier than the 2026-07-22 date embedded in the header's name.